`VertexBackend`, `vertex::Client` and `AnthropicVertexClient` are language-specific names for one thing: the Anthropic client SDK's support for Claude Models on Google Cloud (Google managed), generally called `AnthropicVertex`. Java uses `VertexBackend`, Rust uses `vertex::Client`, and C# uses `AnthropicVertexClient`. The Go name is `vertex.WithGoogleAuth()`, the PHP name is `Anthropic\Vertex\Client`, and the Ruby name is `Anthropic::VertexClient`.